Quoting an event at a catering company follows a fixed routine: a written guide to portion sizes, a script that scales ingredient quantities, and a supplier price sheet. A developer pastes all three into every request, even when the customer only asks about menu options.

Agent Skills, launched in beta (`skills-2025-10-02`) on October 16, 2025, gave this material a proper container. A Skill was an organized folder of instructions, scripts, and resources that Claude loaded dynamically to perform a specialized task. The quoting routine fits the three parts directly: the guide is the instructions, the scaling code is the script, and the price sheet is the resource. A company's own Skill was uploaded through the Skills API (`/v1/skills` endpoints).

One requirement applied to every Skill: the code execution tool had to be enabled.